Anyone wondering which code the evaluation of the "Content policy enforcement with Claude" cookbook exercises will find that it shares its modules with the guide. Both draw on the same two files from the cookbook folder, `capabilities/content_moderation` in the anthropics/claude-cookbooks repository: `engine.py` and `pipeline.py`. So the labeled samples in the evaluation pass through the modules that a reader of the guide imports.